Before demoing a garden-planning assistant hosted on Azure App Service, its author wants proof that the keyless Claude login works and considers testing from a laptop. Workload Identity Federation (WIF) with a managed identity is verified from the Azure resource itself, where the platform's token endpoint (`IDENTITY_ENDPOINT` on App Service) hands out the Microsoft Entra token. Run the code that fetches this token and exchanges it at `POST /v1/oauth/token`.

Success is a `200` response with two things to look for: an `access_token` that begins with `sk-ant-oat01-`, and `expires_in`, counted in seconds.

A refusal is a `401` of type `authentication_error` whose message reads `Authentication failed`. The response is opaque and names no cause. The deny reason is on the authentication history page in the Claude Console, at `https://platform.claude.com/keys/workload-identity?tab=history`.